Key figures in a deliverable that Claude built with a Skill should be followed back to where they came from before the file leaves the analyst's desk. The review resembles checking a first draft from a new analyst, and anything that fails to tie out can be pointed out to Claude for revision. Tracing important numbers to their sources is a habit meant for the six Claude for Financial Services Skills, a research preview offered to Claude for Financial Services users by waitlist, and it extends to work done beyond those six.